**Which class do I inherit from to hook my own browser up to Claude, and do I have to fill in every method?**

Subclass `BetaAbstractBrowserToolset20260801`, the abstract base of the browser toolset that is in beta in the Python and TypeScript SDKs. Your subclass is the driver, the code that operates the browser. Override only the members (actions such as `navigate` or `screenshot`) that your browser supports. The SDK sends the ones you skip to the API as disabled.

Overriding `execute` to add hooks changes this. The SDK then counts every member as implemented, so Claude is offered each member that's on by default. Switch off those you can't serve through `configs`:

```python
# MyBrowser is your driver subclass
browser = MyBrowser(backend, configs={"navigate": {"enabled": False}})
```